An operations manager at an architecture firm is about to create a brand-new Claude Enterprise organization. His designers hope to ask Claude to look up information online from the first day, and he wonders whether someone has to switch that on first.

According to Anthropic's Claude changelog entry of December 16, 2026, web search is on by default for new Enterprise organizations. The feature lets Claude search the web and read linked pages, so a new organization starts with it enabled. Organizations with HIPAA or CMEK, and those on K-12 programs, aren't affected by this default.

He should also know that search results count toward usage. The January 15, 2027 date in the same entry concerns existing Enterprise organizations that haven't saved a setting, and custom roles that can use chat.